**Eight large files reduced to one short summary**

How small can a long history become? In a Claude Cookbook run published March 20, 2026, an agent's context stood at 5,635 tokens on turn 5, right after the agent had finished reading eight research reviews of roughly 27,000 tokens apiece. Everything before that point had been distilled at turn 4 into a summary of about 2,783 tokens. The mechanism was compaction, the beta `compact_20260112` context edit of the Claude API, set to trigger at 180,000 input tokens.